The kind of app being built points to the Zoom OAuth flow it should use. A chat bot calls for the Chatbot flow, and an app running on a TV or kiosk calls for Device Flow. A SaaS app is matched with User OAuth, while backend automation is matched with Server-to-Server (S2S) OAuth. These four pairings are given in the comparison table of the OAuth flows guide that ships with the Zoom plugin for Claude in Anthropic's knowledge-work-plugins repository.